**Where the "Secure link to log in to Claude Console" email comes from**

An email with the subject "Secure link to log in to Claude Console" carries a link for logging in to a Claude Console account. It is sent after an email address is entered in the field on the Console's login screen and the email option is clicked. That option, the alternative to signing in with Google credentials, is named "Continue with email."